**Q: Was it hard for Grafana Labs to integrate Claude? And does being an open-source company make any difference?**

Grafana Labs found it straightforward. Maurice Rochau, Senior Product Manager at the company, said, "Integration with Claude is easy due to the available docs and best practices." Open source mattered too, according to Anthropic's case study. Grafana has extensive public documentation, community contributions and openly available code, and the case study said the company benefits from Claude's ability to understand that ecosystem deeply. The main models in Grafana Assistant at the time were Claude Sonnet 3.7 and Claude Haiku 3. The ease of integration let Grafana move quickly from concept to working prototype.